# What tool-result clearing covers, and where it stops

A long-running agent on the Claude API faces two context problems. One is the hard limit of the context window, which cuts a run off. The other is context rot: as the token count in the window grows, recall of information from that window declines. Tool-result clearing, the `clear_tool_uses_20250919` context edit available under the beta `context-management-2025-06-27`, addresses both by keeping the window bounded. It replaces older tool results with placeholders, a mechanical edit that carries no inference cost.

Because nothing is summarized or written, clearing has no prompt to tune, which sets it apart from compaction (summarizing the conversation) and from the memory tool. Its controls are three numeric settings, `trigger`, `keep` and `clear_at_least`, and one list, `exclude_tools`.

The price is that a cleared result is no longer in the conversation. An agent that reaches its final synthesis has two paths: rely on its own notes together with whichever recent results survived, or call the tool a second time. Thorough notes make the first path work well. Sparse notes mean the synthesis can omit details that the agent read earlier and never recorded.

Clearing also has a narrow reach. It acts only on tool results, so the agent's reasoning and the user's messages keep accumulating, and it carries nothing from one session to the next. Persistence is the job of the memory tool, which gives Claude a memory file directory for storing and retrieving information across conversations. Claude can create, read, update and delete files there, and they last between sessions, so knowledge builds up over time without all of it occupying the context window.